Before developers update their terminal tool

Grace leads platform engineering at a software company. Workforce Identity sign-in already works for Claude Desktop on 3P with Google Cloud's Agent Platform (formerly Vertex AI), and she manages the configuration from the Enterprise Admin Console. Her developers also sign in to the organization from Claude Code in the terminal, and an update is planned.

With both conditions true, Grace must add a second redirect URI, the one for the terminal, before developers use Claude Code 2.1.345 or later.

One setting changes this. `inferenceVertexWorkforceAuthFlow` set to `broker` runs the desktop sign-in through the OS identity broker instead of the system browser, an option for Microsoft Entra ID on Windows and macOS. With `broker`, developers keep using their own Google Cloud credentials in the terminal, and Grace needs the second URI only if she allows browser sign-in.